A short-lived Anthropic access token is what an Azure workload holds once it has authenticated to the Claude API through federation. To get one, it hands Anthropic a JSON Web Token (JWT) as proof of its identity. On Azure, the issuer of that JWT is Microsoft Entra ID, and the mechanism is called Workload Identity Federation (WIF). A team that has set it up on one Azure platform will find the same sequence of steps on the others.